**Q: Our sales team's performance dropped 30% last quarter, and I'd love Claude's help working out why. How do I make sure it looks at this from more than one angle?**

Add process steps to the prompt, which are specific steps for Claude to follow before it gives its final response. For a drop like this, the steps can force Claude to consider four areas: market conditions, individual performance, organizational changes and customer feedback. Claude might not naturally explore those areas without specific direction, so name each one in the prompt. A step might read "consider market conditions", with similar steps for the other three. Process steps are particularly valuable for troubleshooting complex problems and for situations where you want Claude to consider multiple perspectives.